A developer whose Claude Console organization blocks API key creation can still log in to Claude Code, because v2.1.242 and later support signing in to Console without an API key. The path starts at `/login`, where picking the Anthropic Console account leads to a question about the sign-in method. Before taking the keyless route, make sure `ANTHROPIC_API_KEY` is unset. This won't help if the organization has turned off sign-ins without an API key, and certain configurations, including cloud provider use, hide the option.